**Q: I assumed that a self-running monitoring agent needs production credentials and a careful prompt telling it to behave. Is that how it's kept in bounds?**

No on both counts. In the autonomous monitoring loop of Stage 6 (Maintain) of the AI-native SDLC playbook, permissions and managed settings deny Claude production access. The tier boundaries, which set what happens at each level of deviation from a metric's mean, are enforced from version-controlled config. The example file `bands.yaml` contains these tiers:

```yaml
tiers:
  1sigma: { action: log }
  2sigma: { action: diagnose,
            tools: "Read,Grep,Bash(gh run view *)" }
  3sigma: { action: propose,
            routes: [pull_request, runbook:rollback-deploy] }
```

There is also a record of what happened: invocations, findings and triage decisions are each logged with a timestamp.